Weeks of development shrinking to days would make some projects feasible that were not viable before, and would let organizations move faster on market opportunities. Anthropic makes this forecast under the label "Timeline compression changes project viability." It is one of three predictions in Trend 6 of the 2026 Agentic Coding Trends Report, the trend about productivity gains reshaping software development economics.